A figure of 64k tokens is the suggested starting value, to be tuned afterward, when Claude Opus 4.8 runs with the effort parameter (which balances intelligence and token spend) at `max` or `xhigh`. The model needs space for thinking and for acting across tool calls and subagents. The setting that provides this space is the max output token budget, which should be large at those two levels.